LaunchNotes is a plugin listed in the Claude plugin marketplace, at claude.com/marketplace/plugins/launchnotes. The listing carries the label "Anthropic verified". Its stated role is to bring LaunchNotes into the user's AI assistant, and the page introduces it with the words "Bring LaunchNotes into your AI assistant".